`report.html`, the output of the hillclimb eval renderer for Claude Platform, reflects exactly which optional fields its `state.json` contains. A field that is present is shown, and a field that is absent is hidden. Reps, splits, judge explanations, attachments and confidence intervals (CIs) therefore appear only for states that carry them. A state with only the required `metrics`, `variants` and `examples` still renders, and a state with all of those extras renders each one.